Geekbot's Claude marketplace listing names four groups that the Slack and Microsoft Teams assistant helps: engineering managers, people/HR managers, team leads and remote teams. It also gives sample requests that these users can make, namely "Collect team blockers", "Monitor employee engagement", "Run a pulse survey" and "Submit my daily update", and indicates that more are possible. The feature requires a Geekbot paid plan.